Someone who holds only an Admin API key cannot add a service account to a workspace through the Claude API, since the beta endpoint `POST /v1/organizations/workspaces/{workspace_id}/service_accounts` does not accept that kind of key. The credential has to be obtained either by running `ant auth login --scope org:admin` or through a workload identity federation rule. Both routes supply what the endpoint requires: an OAuth access token with the `org:admin` scope.